A prompt rewrite in an app built on Claude might keep answer quality steady while making replies longer, slower or more expensive. To see such changes, a developer needs per-case records of more than the grade: how many words or tokens came back, how many tools were called, whether there was a refusal, whether generation ran into the `max_tokens` limit, whether structured output followed its format, what the case cost, and its latency. These are called side-channel metrics, and the eval runner, the program that executes the app on each input, can log them all.